Does the driver object go straight into `tools`, or does it need converting first? For Claude's beta browser toolset used without the tool runner, the answer depends on the SDK language. The Anthropic Python SDK accepts the driver, your subclass of `BetaAbstractBrowserToolset20260801`, as it is:

```python
response = client.beta.messages.create(
    model="claude-opus-5-6",
    max_tokens=1024,
    tools=[browser],
    messages=messages,
)
```

A matching request in the Anthropic TypeScript SDK lists the driver as `tools: [browser.toJSON()]`.